**Worked example: from a test case to a request for Claude**

This example traces one test case through the prompt evaluation setup in the Claude Academy course "Claude with Amazon Bedrock".

**The dataset.** An evaluation dataset holds input examples, known as test cases. In the course it is a JSON array of objects, and each object has a `"task"` key:

```json
[
  {
    "task": "Create a Python function to extract the AWS account ID from an ARN"
  }
]
```

**The prompt.** The course begins with a simple first version to keep things manageable. "Prompt v1" is a Python f-string template:

```python
prompt = f"Please provide a solution to the following task: {task}"
```

**Combining them.** The value of `"task"` fills the `{task}` placeholder, which produces this text:

```text
Please provide a solution to the following task: Create a Python function to extract the AWS account ID from an ARN
```

That text is sent to Claude. Every other test case in the array goes through the same combination, and the set of responses shows how well the prompt performs across different scenarios.

**The other scenarios.** The course has Claude generate its dataset, and the result contains realistic AWS tasks. Besides extracting account IDs from ARNs, it includes writing JSON schemas for EC2 configurations and creating regex patterns for S3 bucket names. One template is therefore tried against a Python task, a JSON task and a regular expression task.